Anthropic's customer-escalation skill, part of its customer-support plugin, says that an escalation should be clear about what it needs from the team receiving it. The skill's reasoning is that "investigate," "fix" and "decide" are different asks. A support agent who escalates an issue to engineering, product or leadership is therefore expected to say which of those outcomes is wanted.